**A one-tool server on port 9000 for tunnel tests**

A single greeting tool is enough to try out an MCP tunnel on Claude Platform (research preview). This Python script serves it over streamable HTTP on port 9000:

```python
from mcp.server import MCPServer

mcp = MCPServer("hello-server")


@mcp.tool()
def hello(name: str = "world") -> str:
    """Say hello to someone."""
    return f"Hello, {name}!"


if __name__ == "__main__":
    mcp.run(transport="streamable-http", host="0.0.0.0", port=9000, stateless_http=True)
```

Saved as `hello_server.py`, it runs in Docker Compose on `python:3.13-slim` through `pip install --quiet mcp && python hello_server.py`, in a service named `hello-mcp`.